The platform engineer at a video game studio wants agents to process build logs on the studio's own Kubernetes cluster, which runs outside Google Kubernetes Engine. She tries gVisor on the nodes, then Kata, and neither one works on those machines. She wonders whether the project ends there.

It can continue. Self-hosted Claude Managed Agents normally relies on gVisor or Kata, the sandboxed runtimes that separate agents' commands from the node's kernel, and Anthropic recommends them. When nodes can run neither, the sandboxes can run as ordinary containers under `runc`, the standard container runtime.

The setup has four steps: reserve nodes for sandboxes with a label and a taint, create a Kubernetes RuntimeClass named `runc`, name that class in `cma-values.yaml`, and install or upgrade the sandbox Helm chart. The cost is weaker isolation, because under `runc` agents' commands share the node's kernel.